# Worked Example: Planning a Claude Code Pilot

Suppose an engineering director wants to pilot Claude Code, Anthropic's agentic coding tool, which understands a codebase, edits files and runs commands. She plans the pilot using Anthropic's article "How to scale agentic coding across your engineering organization."

**Choosing the group.** The article recommends 20-50 developers who already use AI-assisted tools, so she recruits within that range and uses existing experience as the selection criterion. The group has three purposes: to validate the technology against the company's codebase, to identify useful workflows and to develop internal expertise.

**Assigning the work.** She distributes the five activities that the article suggests:

- Some developers create custom slash commands for common tasks such as database migrations or feature scaffolding.
- Others build CLAUDE.md files that capture coding standards and project-specific context.
- A few identify repetitive workflows worth automating, including boilerplate generation, test creation and dependency updates.
- One sets up a dedicated channel for troubleshooting and knowledge sharing.
- Another develops wrapper scripts for third-party tool authentication.

**Planning for reuse.** A CLAUDE.md file documents repository conventions, environment setup and project-specific behaviors. Because the article says the value of these files grows when they are shared systematically across teams, she plans for the pilot's files to reach other teams rather than stay with their authors.

**Closing the pilot.** Before access expands, she collects the patterns that the group has documented. Following the article's advice, that record covers what didn't work alongside what did.